**Reading past the dot**

Kwame, a graduate student using his lab's Google Cloud project, pastes only the first half of a Claude Code error into the group chat, and nobody can tell him what broke. The complete line was:

```text
API Error: Could not load Google Cloud credentials · invalid_grant. Check or refresh your Google Cloud credentials and try again.
```

In Claude Code's `Could not load AWS credentials` and `Could not load Google Cloud credentials` errors, the detail after the `·` names the specific cause. Examples include:

* an expired SSO (single sign-on) session
* `Could not load the default credentials`, which reports missing application default credentials
* `invalid_grant`, which reports a revoked sign-in

Kwame's sign-in was revoked, so he runs `gcloud auth application-default login` and retries. Before v2.1.267, Claude Code printed only this detail text after `API Error:`, without the leading phrase.